**Reporting a problem to the Claude Tag team**

To tell the people who build Claude Tag about something that went wrong, you can stay in Slack. A message like `@Claude !feedback the channel summary skipped the pinned thread` brings up a form with that sentence already filled in as an editable draft, which you can revise before submitting. A note alongside the form explains what the report contains. The added words are optional, and plain `@Claude !feedback` opens the form as well.